The page of a newly created Sign in with Claude (beta) OAuth app in the Claude Console shows the client ID, which is public. On its **Appearance** tab, you add the app's homepage, click **Save changes**, and then upload the logo. On its **Settings** tab, you add another redirect URI (the address the browser returns to after sign-in) if your product and your connector use different ones, and click **Save changes**.